**Q: If I ask root-cause-capa to write the 8D, I get all eight sections filled in and ready to send to the customer, correct?**

Not quite, on both counts. The 8D is a corrective action report with sections D1 through D8. When the root-cause-capa skill in Claude for Manufacturing drafts it, D1–D5 and D7 are populated, while D6 and D8 are left as placeholders. The customer-facing version, called the customer pack, does not go out automatically either. It is redacted, the redaction is presented as a reviewable diff, and it must be approved before anything leaves. The skill's quick start lists both steps:

```
→ Draft the 8D: D1-D5 and D7 populated, D6 and D8 left as placeholders
→ Customer pack: redact as a reviewable diff, approved before anything leaves
```